**Dropping thinking blocks from older turns**

To retain thinking blocks only on the latest few assistant turns and strip them from earlier ones, a beta Messages API request adds an entry to `context_management.edits` with the type `clear_thinking_20251015`. How many recent turns hold on to their thinking is set through `keep`: a `thinking_turns` object with a numeric `value`, as shown for three turns, or the string `"all"`.

```json
{
  "type": "clear_thinking_20251015",
  "keep": {"type": "thinking_turns", "value": 3}
}
```